**Fields and users of `CoordinateTarget`**

`CoordinateTarget` carries three fields in the Claude API's browser use tool (`browser_toolset_20260801`): `type` set to `"coordinate"`, plus integer `x` and `y` in viewport pixels.

```json
{"type": "coordinate", "x": 640, "y": 215}
```

`left_click`, `right_click`, `middle_click`, `double_click`, `triple_click` and `hover` accept it and can alternatively take an element reference. Five other members accept this shape alone: `scroll`, `mouse_move`, `left_mouse_down`, `left_mouse_up` and `left_click_drag`, the last of which uses it for both `from` and `target`.